**I searched the Ruby SDK for `AnthropicBedrock` to send user profile IDs over `bedrock-runtime` and the name doesn't match. Is it a separate install?**

No. The `bedrock-runtime` client, `AnthropicBedrock`, comes in the same SDK package for Amazon Bedrock as the `bedrock-mantle` client. Several languages name it differently:

| Language | Name |
|---|---|
| Ruby | `Anthropic::BedrockClient` |
| PHP | `Bedrock\Client` |
| Rust | `bedrock::Client` |
| C# | `AnthropicBedrockClient` |
| Go | `bedrock.WithLoadDefaultConfig()` |
| Java | `BedrockBackend` |

For Ruby, look for `Anthropic::BedrockClient`. The latest version accepts the user profile ID the same way the `bedrock-mantle` client does, while an earlier version leaves Claude requests unattributed unless you add the ID yourself. Check which models need an earlier SDK version before you upgrade.